**Review of an Enterprise Managed Auth declaration**

An Enterprise Managed Auth declaration is a connector developer's statement, made in the Claude developer portal, that the server supports auto-connect for organizations on Team and Enterprise plans. Anthropic may review the declaration before it marks the listing. The review always happens when the server's metadata doesn't list the ID-JAG grant profile, where ID-JAG is the Identity Assertion JWT Authorization Grant that the identity assertion is based on. Only Verified listings are marked as supporting the feature.